Two Claude configurations finish an eval two points apart, each after one pass. That gap does not establish a winner, since one recorded small eval set moved about 8 points from sampling alone (±6 when repeated). In a cost search over model and effort pairings, a lone pass is treated as pass/fail evidence only. To compare the two from single runs, look at tool rounds, output tokens and realized thinking tokens per case, the signals collectively called telemetry.